**Q: In the Docker setup for the openshell-policy quickstart, which network does the OpenShell gateway sit on?**

It runs as a container on Docker Desktop's host network. On a Mac that is the network of Docker Desktop's Linux VM, not the Mac's own. That VM network is where NVIDIA OpenShell's per-sandbox supervisors dial the gateway. Connections to it require mTLS, meaning mutual TLS, in which the client presents a certificate as well as the server. This is the arrangement that the openshell-policy directory of Anthropic's claude-quickstarts repository describes for machines where OpenShell's host binaries cannot run. Nothing on the Mac itself can reach the VM's network, so the quickstart runs its tools in a separate ops container beside the gateway.